An accountant preparing a partners' meeting deck admits he has no eye for color and wants a tested-looking trio to start from.

Ten named palettes appear in the pptx skill, Claude's PowerPoint instructions in Anthropic's anthropics/skills repository. Each gives a primary, a secondary and an accent color as hex codes. They are offered as inspiration, with the advice to choose colors that match the topic.

Midnight Executive, for example, uses `1E2761` (navy) as primary, `CADCFC` (ice blue) as secondary and `FFFFFF` (white) as accent. Charcoal Minimal uses `36454F` (charcoal), `F2F2F2` (off-white) and `212121` (black). The other eight are Forest & Moss, Coral Energy, Warm Terracotta, Ocean Gradient, Teal Trust, Berry & Cream, Sage Calm and Cherry Bold. The accountant can start from whichever suits his subject.